Claude Code CLI version 2.1.199 is the minimum needed to pick up a Claude Enterprise organization's default model; members on earlier versions won't receive it. Versions 2.1.196 through 2.1.198 had an additional bug: setting a specific organization default caused other enabled models to disappear from the model picker in the CLI and the VS Code extension. Updating to 2.1.199 or later fixes both issues.